**A ticket filed too soon**

A fishing-charter booking site tries to publish a new trip-briefing plugin and gets a server error. One response header appears to forbid another try, so the developer starts writing to support.

There is a step left. On a failed upload in the Plugins API on Claude Platform, `x-should-retry: false` warns only against repeating the request unchecked. The procedures for finding out whether an upload was stored remain in force.

For Create a plugin, the procedure is to send the create again and read the reply: success, `409 plugin_name_taken`, or another failure. For Create a version, list the versions, look for yours among those newer than the recorded `latest_version_id`, and resend only if none is found. Use backoff between uploads. Support, with the `request_id`, comes once a limit of your own choosing is reached.